To save disk space on his laptop, a data engineer pointed part of his repository's hidden `.git` folder at files on another drive. He did it with a symbolic link, or symlink, which is a file system entry that stands in for a file or folder stored elsewhere. Later Claude Code showed a message containing `git could write through a symbolic link in it`.

Claude Code's recovery step applies when you made `.git/index` or an entry in `.git/objects` a symlink. In that case, replace the symlink with a copy of its target. The engineer checks both places and finds that his link is an entry in `.git/objects`. He looks up where it points, removes the link, and puts a real copy of the target at the same path. Had he linked `.git/index`, the repair would be the same: swap the link for a copy of the file it pointed to.